**Anthropic SDK for Rust: basic message program**

The Anthropic SDK for Rust (public beta) sends a message from an async `main` marked `#[tokio::main]` that returns `anthropic::Result<()>`. The function creates a client that reads `ANTHROPIC_API_KEY`, builds the parameters, awaits the request and prints the response text.

```rust
use anthropic::{
    Client,
    types::messages::{MessageCreateParams, MessageParam, Model},
};

#[tokio::main]
async fn main() -> anthropic::Result<()> {
    let client = Client::from_env()?; // reads ANTHROPIC_API_KEY

    let params = MessageCreateParams::new(
        Model::ClaudeOpus5_6,
        [MessageParam::user("Hello, Claude")],
        1024,
    );
    let message = client.messages().create(params).await?;
    println!("{}", message.text());
    Ok(())
}
```